Mid-game, players ask a board-game rules helper to settle disputes, and the table goes quiet for too long. The developer shows answers as they arrive and reuses the rulebook prompt across calls, so he believes the basics are covered.

He asks `/claude-api latency-optimize`, "we already stream and cache, what's left?" It doesn't re-teach streaming or caching, but it checks from the code or logs that both work before looking past them. For caching, the sign is cache reads above zero on his Claude API calls. Having a feature in the code and having it take effect are separate matters.

After that check, the remaining changes are the answer: those that fit this code, one line each. Any paid lever that fits comes last, marked as costing more. Nothing is edited, and the reply ends with one priced offer to measure.